**Q: New to this. Our product runs on Claude and we want to offer ZDR on Covered Models to customers. Do I create the workspaces first or is there paperwork?**

The terms come first. Accept the Platform Zero Data Retention terms at portal.anthropic.com, then complete the required steps for each model by the dates Anthropic provides. In three cases you should check with your Anthropic account team first: you don't see the terms in the portal, you use Claude through a cloud platform, or you already signed zero data retention (ZDR) terms outside the portal. Only eligible platforms can offer ZDR on Covered Models to customers, and the Claude Console workspace setup that follows applies to Legacy ZDR, not Enterprise Frontier Safeguards (EFS).